**Empty history on a new laptop**

Someone who has worked with Claude in Excel on a desktop and then opens the add-in on a laptop starts with an empty conversation list. Signing in as the same person does not bring the earlier chats across. This is expected in Claude for M365, where each device holds its own local store and conversations are never synced from one device to another.